On Friday, a developer of a warehouse-inventory chatbot swapped the Claude model, lowered the effort setting and rewrote the system prompt, all in one go. The eval came back cheaper but slightly worse. Nobody can say which change saved the money and which one hurt the answers.

A Claude cost-reduction search avoids this with the rule of one lever per round against a frozen arm. A lever is one axis that can be changed, such as the model, the effort or the prompt. The frozen arm is the configuration kept unchanged for comparison.

The developer restores the earlier setup as the frozen arm and moves exactly one axis, for example effort alone. The other two changes wait for rounds of their own. With a single thing moving each time, both wins and regressions are attributable to a specific change.